A colleague's runbook tells a GitOps engineer at an outdoor-gear shop to run a forced Helm upgrade after clearing a wrong saved hostname. Her cluster, which connects Claude to the returns system, is managed by Argo CD, and she suspects that the runbook doesn't match.

She is right. For a Claude Enterprise MCP tunnel with a server certificate that the setup component issues, Argo CD users skip `helm upgrade` with `--set setup.force=true`. Immediately after removing the stored domain, she starts a full sync with no `setup.force`. Speed matters because new pods can't start until setup passes. Before editing any value, she should have turned off automated sync, recorded `setup.skip` and set it to `false`; both settings are restored at the end. If setup fails, she corrects the error and repeats the sync. Research preview tunnels require release 3.0.0 or later.